# Vendor Intake Form, Completed: Claude Fable 5.1

An engineering group filled out this internal form before adding Anthropic's Claude Fable 5.1 to its list of approved tools.

**What does the model take in and produce?** Requests may contain text, images or both. Responses are text only, so the model can describe a screenshot but does not return a picture.

**Where can it be used, and under which identifier?** Seven platforms offer it.

| Platform | Model ID |
| :-- | :-- |
| Claude API | `claude-fable-5-1` |
| Claude Platform on AWS | `claude-fable-5-1` |
| Microsoft Foundry | `claude-fable-5-1` |
| Claude Models on Google Cloud (Google managed) | `claude-fable-5-1` |
| Claude Models on Google Cloud (Anthropic managed) | `claude-fable-5-1` |
| Amazon Bedrock | `anthropic.claude-fable-5-1` |
| Amazon Bedrock (bedrock-runtime) | `global.anthropic.claude-fable-5-1` |

**Is the product still supported?** Its status is "Active (legacy)". The model was released on September 1, 2026, continues to be available, and will be retired no sooner than September 1, 2027. That date is the earliest possible retirement, not an announced shutdown. Anthropic recommends considering a move to Claude Fable 5.2, which is the current Fable model.

**Are there related editions?** Claude Mythos 5.1 has the capabilities, specifications and pricing of Claude Fable 5.1, but it is open only to organizations verified through one of Anthropic's verification programs, such as the Cyber Verification Program. There are two ways to ask for it: apply to the program that covers the use case, or contact the organization's Anthropic, AWS or Google Cloud account team. The group is requesting Claude Fable 5.1 only.